Claude Skills sit at a higher level than individual tools. Developers who already know tools and MCP (Model Context Protocol) may wonder what Skills add, and the answer is in what a Skill contains: it combines instructions, code and resources in a single package. That combination is the reason a Skill counts as a higher-level building block than any one tool that Claude can call.